An IT administrator at a design studio wants the office network to reach the Claude apps gateway, except for one guest subnet that sits inside the same address range. She worries that allowing the large range will let the guests in, and that locking things down will break health checks.

The `access_control` block in `gateway.yaml` handles this with two lists, `allow_cidrs` and `deny_cidrs`, both empty by default. They match the client address after `trusted_proxies` resolution. The gateway checks `deny_cidrs` first and rejects a matching client even when `allow_cidrs` matches too, so she puts the guest subnet in `deny_cidrs` and the office range in `allow_cidrs`.

Once `allow_cidrs` has any entry, the gateway is default-deny and refuses every address outside the list. Her health checks keep working, because `/healthz` and `/readyz` are exempt from `allow_cidrs`. She should keep the probes' source address out of the range she denies.